**Q: My status line script prints its text fine, then a last command in it fails. Shouldn't Claude Code still show what was already printed?**

No. Claude Code displays a status line script's output only after the script exits with code 0. Text printed earlier doesn't help if the script ends with a non-zero exit code: the status line goes blank. A script that produces no output leaves it blank too. So check both conditions, a zero exit code and some text on stdout rather than stderr. Running `claude --debug` helps here, because it logs your script's stderr on every status line invocation and its exit code on the first invocation in a session.